Comparing two runs of a small benchmark that you built for Claude from your own work only makes sense under one condition: Claude received identical material both times. A draft paragraph that is reworded between runs leaves you with results that can't be set side by side. For this reason, Claude Academy's beta course "AI Fluency for Scientists" requires each item's input to stay exactly the same on every run.